A records manager emails the legal department: which disputes have lately stopped requiring staff to keep everything? The in-house lawyer who gets the question can't recall the dates.

She can run `/legal-hold --status` from the litigation-legal plugin in Anthropic's claude-for-legal repository and look at the bottom of the report. After the active holds and the items needing attention, the template ends like this:

```markdown
## Recently released

[last 5 released holds with dates]
```

Releasing a legal hold means formally closing it, usually when the matter closes. The `--release` mode sets `released: [YYYY-MM-DD]` in the matter log, `_log.yaml`, which is the file that the status report reads. The list shows the last 5 releases, so a hold with five later releases after it won't appear there.